A default of `high` on the Claude API and a thinking mode marked "always on" together describe how this model reasons out of the box. The `high` value belongs to the effort parameter, which steers the amount of thinking. The always-on mode is adaptive thinking, where the model chooses how much thinking to do. Both settings are listed for Claude Mythos 5 (`claude-mythos-5`).